**Building a form for Claude's thinking options: which extra inputs should appear for each type?**

Tie the inputs to the selected `thinking.type` in the Messages API:

| `type` | Other fields |
| --- | --- |
| `"adaptive"` | `display`, `block_binding` |
| `"enabled"` (deprecated) | `budget_tokens` (required), `display`, `block_binding` |
| `"disabled"` | None |
| `"between_tools"` | None |

`display` sets which text the thinking blocks hold. Hide it, and drop it from the payload, when the user selects `"disabled"` or `"between_tools"`, because either pairing returns a 400 error.

`block_binding` is part of Claude's preserved thinking feature and is in beta. It needs the `thinking-binding-controls-2026-08-01` beta, so offer that input only when your requests opt in. Like `display`, it goes only with `"adaptive"` and `"enabled"`.